`client.beta.messages.thread(...)` sends nothing over the network. In the Python SDK it returns a helper for message threads, a beta Claude Messages API feature, and accepts Messages request fields such as `model`, `max_tokens`, `system` and `cache_control`. The first `send` creates the thread with the full conversation, later ones continue it with just the new message, and the helper supplies the beta header.

```python
client = anthropic.Anthropic()

thread = client.beta.messages.thread(
    model="claude-opus-5-6",
    max_tokens=1024,
    system="You are a chess coach.",
)
thread.send({"role": "user", "content": "Teach me an opening."})
second = thread.send({"role": "user", "content": "How do I defend against it?"})
```